**Spend Limits API for Claude Enterprise: which routes read and change a member's limit?**

The API has eight endpoints split between two resources, and four of them belong to the spend limits resource:

```
GET    /v1/organizations/spend_limits/effective
GET    /v1/organizations/spend_limits/{spend_limit_id}
POST   /v1/organizations/spend_limits
DELETE /v1/organizations/spend_limits/{spend_limit_id}
```

Together they let you read each member's effective spend limit (the one that actually applies) and period-to-date spend, and set or clear a per-user override, which is a limit assigned to one specific member. `POST` sets the override and `DELETE` clears it. The remaining four endpoints belong to the other resource, spend limit increase requests. All of them need an Enterprise Admin API key, with `read:spend_limits` for `GET` and `write:spend_limits` for `POST` and `DELETE`.